**Questions and answers: the IRC's Claude pilot as an experiment**

*What was the International Rescue Committee (IRC) testing?*
Kristy Crabtree, global lead of technology for programs at the IRC, said, "We went into this truly as an experiment." She named three questions. Could Claude efficiently generate high-quality visualizations from tally-sheet data in inconsistent formats? Would people trust those visualizations? Would they bring them into decisions about programs?

*Did staff save time?*
In the pilot's feedback surveys, all health and measurement respondents said they were working more efficiently. The saving was four or more hours per month for half of them and two to three hours for another 30%.

*Could local staff shape the tool themselves?*
In Burkina Faso, Measurement Advisor Banny Attiey acts as the local measurement focal point and updates the Claude-built dashboard in natural language when health facility teams request changes. Attiey said that steering the data presentation took no special expertise, and called the dashboard "a step forward in real-time support for decision making."

*Did the visualizations enter planning?*
Teams previously worked from two or three indicators. The pilot health team's strategic planning came to draw on all core indicators. Crabtree said that even in their first data review meeting, health care workers went "pretty immediately into, 'how can we think about this strategically'."

*Did anyone act on what the dashboard showed?*
One case involved maternal care. The dashboard revealed that medical personnel attended only 1,762 births from January through May 2026 in areas where more than 6,000 pregnant women had prenatal checkups at IRC-supported facilities. This previously unseen gap prompted a field investigation, which found women in conflict-affected areas traveling to relatives in safer places or depending on trained community midwives when health centers close.